Iterating on a Zoom Team Chat or Chatbot integration can break production, and the suggested safeguard is to maintain two apps instead of one. One is a "dev" app and the other is a "prod" app. That suggestion comes from the deployment guide in the team-chat skill of the partner-built Zoom plugin for Claude, which is published in Anthropic's knowledge-work-plugins repository on GitHub.